**`data` and `next_page` in a List Memory Versions response**

`data` and `next_page` are the two top-level fields of a successful (200) response from List Memory Versions, the beta Claude API endpoint for a memory store's version history. The `data` array holds one page of `memory_version` objects. The `next_page` field holds a cursor string, such as `"page_MjAyNS0wNS0xNFQwMDowMDowMFo="`, that the caller supplies as the `page` query parameter to get the following page. When no more results exist, `next_page` is `null`.